Sign in with Claude (beta) puts Claude in the role of an OpenID Connect provider, the party that tells an app who is signing in. The app receives an ID for the person that is unique to that app. It may also request the person's name and email address. The person's Claude data, plan and billing stay out of the app's reach.